`Contents: Read` and `Contents: Read and write` are the two permission levels that matter when a fine-grained GitHub Personal Access Token (PAT) serves as the `authorization_token` of a `github_repository` resource in Claude Managed Agents (beta). With `Contents: Read`, the token allows cloning only. `Contents: Read and write` is the level for pushing changes and creating pull requests.